**We run self-hosted Claude Managed Agents on two GKE clusters, one on 1.35 and one on an early 1.36 patch. What order do we do things in for the sandbox API change, and is it the same for both?**

The order is the same: hold automatic upgrades first, then move to `v1beta1`. A cluster earlier than 1.36.3-gke.1767000 serves the Agent Sandbox add-on's `v1alpha1` API, and GKE's automatic upgrades replace that API with `v1beta1`.

What differs is the maintenance exclusion, the GKE setting that holds upgrades:

| Cluster | Exclusion |
| --- | --- |
| 1.35 | `no_minor_upgrades` |
| 1.36 patch before 1.36.3-gke.1767000 | `no_upgrades` |

GKE limits the length of a `no_upgrades` exclusion, so watch the end date on your 1.36 cluster. On both clusters, the move has to finish before the exclusion ends.